**Checklist before sharing an Agent Skill that includes Python scripts**

Work through these checks before teammates start using your Agent Skill, the `SKILL.md` instructions and bundled files that Claude draws on for a task.

1. **Metadata.** Read the `name` and `description` on their own. Claude decides from these two fields whether to trigger the Skill for the current task, so they are particularly critical. Confirm that they cover both what the Skill does and when to use it.

2. **Separators.** Search every file for backslash paths. Change `reference\guide.md` to `reference/guide.md` and `scripts\helper.py` to `scripts/helper.py`, even if you work on Windows. Forward slashes function on all platforms, while backslashes produce errors on Unix systems.

3. **Verbs.** For each script mentioned, check that the sentence tells Claude what to do with it. "Run `analyze_form.py` to extract fields" requests execution, which is the most common case. "See `analyze_form.py` for the field extraction algorithm" requests reading it as reference, which fits complex logic.

4. **Script listings.** A "Utility scripts" heading can hold each script's name, brief purpose and exact command. Field extraction is `python scripts/analyze_form.py input.pdf > fields.json`, listed with sample output such as `"signature": {"type": "sig", "x": 150, "y": 500}`. The overlap check for bounding boxes is `python scripts/validate_boxes.py fields.json`.

5. **Constants.** Look for a comment that explains each configured number, in this style:

```python
# HTTP requests typically complete within 30 seconds
# Longer timeout accounts for slow connections
REQUEST_TIMEOUT = 30

# Three retries balances reliability versus speed
# Most intermittent failures resolve by the second retry
MAX_RETRIES = 3
```